`adspirer-search-agent` is a coordinating skill included in Adspirer Search Ads, the Claude plugin made by Adspirer. It coordinates paid-search tasks on both Google and Microsoft, preserves brand context, and routes work to the more focused Adspirer skills. Changes are gated: the skill obtains approval before any change is made.